**The `notifications/progress` method in MCP**

`notifications/progress` is the method that a Model Context Protocol (MCP) server uses to report progress on a client's request, as defined in specification version 2026-07-28. Its `params` hold the original `progressToken` from the client's request and the current `progress` value so far. Two further values are optional: `total` and `message`.

```json
{
  "jsonrpc": "2.0",
  "method": "notifications/progress",
  "params": {
    "progressToken": "abc123",
    "progress": 50,
    "total": 100,
    "message": "Reticulating splines..."
  }
}
```